**`analytics.connectors.list` and `analytics.plugins.list` (Anthropic TypeScript SDK, beta)**

`client.beta.organization.analytics.connectors.list({ ...params })` performs GET /v1/organizations/analytics/connectors and returns `BetaAnalyticsConnectorActivitiesPageCursor`. In the same beta analytics resource of the Anthropic TypeScript SDK, `client.beta.organization.analytics.plugins.list({ ...params })` performs GET /v1/organizations/analytics/plugins and returns `BetaAnalyticsPluginActivitiesPageCursor`. For each of these two sub-resources, `list` is the only method, and `params` carries the request parameters.

```ts
client.beta.organization.analytics.connectors.list({ ...params })
// -> BetaAnalyticsConnectorActivitiesPageCursor
client.beta.organization.analytics.plugins.list({ ...params })
// -> BetaAnalyticsPluginActivitiesPageCursor
```